Mirela runs operations for a small freight brokerage. She has written down how her team quotes a shipment and wants Claude to follow that procedure, but she has never packaged know-how for Claude and wants instructions on doing it well.

The skill-creator skill is written for this need. It is a guide for creating effective skills, which are packages that extend Claude's capabilities. Its description says it should be used when users want to create a new skill, or update an existing one, that adds specialized knowledge, workflows or tool integrations. It would therefore also apply when Mirela later revises her quoting skill.

The original text is in the GitHub repository anthropics/claude-plugins-official, in the skill-development skill of the plugin-dev plugin, a toolkit for developing Claude Code plugins:

```
plugins/plugin-dev/skills/skill-development/references/skill-creator-original.md
```